**Keeping the 10-minute default except for one quick call (Python)**

With no configuration, a non-streaming Claude API request made through the Anthropic Python SDK times out after 10 minutes. A service might accept that for most work yet want a brief greeting to give up much sooner. A per-request override does this and leaves the other calls alone:

```python
client.with_options(timeout=5.0).messages.create(
    max_tokens=1024,
    messages=[{"role": "user", "content": "Hello, Claude"}],
    model="claude-opus-5-6",
)
```

If every call should have a 20-second limit, build the client as `Anthropic(timeout=20.0)`. The option at both levels is `timeout`.